An engineering lead drawing up next year's roadmap may need to decide when to schedule a Sonnet upgrade. The fixed point to plan around is September 28, 2027. Retirement of the legacy model Claude Sonnet 5.5 (`claude-sonnet-5-5`) will not happen before that day, twelve months after its release on September 28, 2026. The date is a lower bound and not an announced shutdown day. The model stays available for now, and the recommended destination to consider is Claude Sonnet 5.6, the current Sonnet.